# Troubleshooting: no EDR install record from Claude Desktop

**Symptom.** Your organization runs an endpoint detection and response (EDR) sensor in Claude's virtual machine (VM). Claude Desktop is supposed to report the install result to your OpenTelemetry collector on the `claude-desktop` stream every time the VM starts, but you find no record for a start.

**Cases where Claude Desktop sends nothing**

1. The VM failed to start, so no record was produced.
2. The managed configuration doesn't set `workspaceVmEdrPackagePath`. Before Claude Desktop 19.28495.0 this key is called `coworkEDRIntegration`, so check the name against the version you run.
3. The key's name is misspelled in the managed configuration. A typo there produces silence, not a failed event.

**Cases where the record was lost on the way**

- The collector didn't accept the batch. Claude Desktop sends a batch a single time and discards it if the collector doesn't take it.
- The app quit, which can lose a record.

**Cases where your own pipeline removed it**

A successful install arrives as `lam_vm_edr_extension_install_completed`, whose severity is `info`. If your collector pipeline retains only `error` records, it throws that event away while still passing `lam_vm_edr_extension_install_failed`. Change the pipeline to select these records by event name rather than by severity.

**What the gap tells you.** An absent record is not evidence of anything. Because delivery happens once and can fail, the gap doesn't show that the install succeeded, and it doesn't show that it failed.